**Q: I use worktrees and unusual clone flags on macOS. Which layouts stop `claude --cloud` from uploading my local repository?**

On macOS, Linux, and WSL, Claude Code's bundle upload doesn't support starting:

- inside a submodule
- in a clone made with `git clone --separate-git-dir`, `--shared`, or `--reference`
- in a checkout with `core.worktree` set
- in a repository that keeps its refs in the reftable format

For these, start from the main checkout of a plain `git clone`.

A linked worktree with a sparse checkout isn't uploaded either, because `git sparse-checkout` writes settings to the worktree's own `config.worktree` file, which the upload doesn't accept. The same goes for a worktree that Claude Code created with `worktree.sparsePaths`. Start from the repository's main checkout instead.